**Claude created some files with the code execution tool, the response stopped with `pause_turn`, and after I continued, the files had vanished. What happened?**

Most likely the continuation request left out the container ID. With the code execution tool, the Claude API response includes a `container`, and the files made earlier in the turn live in it. The `pause_turn` stop reason means the API paused its server-side tool loop, so you need a follow-up request to finish the turn.

A follow-up that omits the container's ID runs in a new container, and the earlier files are lost. Whenever a paused response has a `container`, send its ID back in the continuation, together with the paused response as-is and the same tools.